`ttl` inside `cache_control` selects the time to live (TTL) of a Claude API prompt-cache entry. A breakpoint, the marker that ends a cached prefix, always has `"type": "ephemeral"`. Leaving `ttl` out gives the default lifetime of 5 minutes, and setting it to `"1h"` gives 1 hour.

```json
"cache_control": {"type": "ephemeral"}              // 5-minute TTL (default)
"cache_control": {"type": "ephemeral", "ttl": "1h"} // 1-hour TTL
```